A solo developer on Claude Ultra brings in colleagues and finds that the Console organization is no longer linked to the old plan for Claude API credits. The team's credits can't be claimed on day one either: a Team owner can do so only after the new plan has been active for 7 days. Both effects, the ended link and the 7-day wait, result from upgrading a Max or Ultra plan to Team.